**`PreToolUse` and a skill's injected commands (Claude Code)**

`PreToolUse` hooks in Claude Code do not fire for injected commands, the shell commands that run while a skill or a command such as `/security-review` loads. A script that already logs or blocks commands on `PreToolUse` therefore misses them. Adding the same script to the `PreSkillShellCommand` event, which requires Claude Code v2.1.332 or later, lets it log or block those commands as well.